`generateToolResponse()` is the hook in the Claude TypeScript SDK's beta tool runner for checking tool results before Claude gets them. Await it inside the `for await` loop on turns where `message.stop_reason === "tool_use"`. When the returned message's `content` is not a string, scan it for blocks where `block.type === "tool_result" && block.is_error`. Throwing ends the loop, and logging without throwing leaves the error for Claude to handle.

```typescript
for await (const message of runner) {
  const toolResultMessage =
    message.stop_reason === "tool_use" ? await runner.generateToolResponse() : null;

  if (toolResultMessage && typeof toolResultMessage.content !== "string") {
    for (const block of toolResultMessage.content) {
      if (block.type === "tool_result" && block.is_error) {
        throw new Error(`Tool failed: ${JSON.stringify(block.content)}`);
      }
    }
  }
}
```